Adding a second email domain to a Claude organization, step by step

A regional theater has staff on @riversidestage.example and an education wing on @riversideyouth.example. Noor, the general manager, created the theater's Claude Team plan with the first address and now wants the education staff included. She knows it can be done but not which buttons to press.

What she needs is to add an allowed email domain. On Team and Enterprise plans, the domain used at creation is allowed for members, and Owners of organizations that are not using domain capture can add others. Noor is an Owner and the theater doesn't use domain capture, so she proceeds:

1. Click "Add or edit domains" under Domains.
2. In the "Update organization email domains" modal, enter riversideyouth.example.
3. Click the "+" button to add the domain.
4. Click the "Save" button.